Several developers at a travel booking company say Claude Code started behaving differently sometime last week. Their administrator, Leila, suspects that someone switched from one shared set of settings to per-group settings, and she has been scrolling chat history to find the day.

The Claude API can give her the time. The Get Claude Code Managed Settings Configuration endpoint, `GET /v1/organizations/claude_code/managed_settings/configuration`, returns `mode_updated_at`, which records when the mode last changed. The mode is how managed settings are served, either `organization` or `rbac_groups`. The value is an RFC 3339 date-time string:

```json
"mode_updated_at": "2019-12-27T18:11:19.117Z"
```

If the mode has never changed, the field is `null`, which would rule out her theory; any script that parses it should allow for that. The endpoint is in beta for Claude Enterprise organizations only, and it needs an organization-level Admin API key with the `read:claude_code_managed_settings` scope plus the header `anthropic-beta: ce-claude-code-managed-settings-2026-10-06`.